Subtitle editors at a documentary studio have a firm preference: when their C# captioning assistant on `claude-opus-5-5` declines a passage, the second attempt should come from `claude-opus-4-8`, whose output they have already reviewed.

Server-side refusal fallbacks on the Claude API have an array form for naming the backup model explicitly. In the Anthropic C# SDK it goes on the beta messages request (`client.Beta.Messages`):

```csharp
Fallbacks = new([new("claude-opus-4-8")]),
Betas = ["server-side-fallback-2026-07-01"],
```

The beta string is the same one that the `"default"` form, `new Default()`, uses. The outer `new(...)` has to stay, because a bare `[...]` assigned to `Fallbacks` does not compile on the request. Both forms are documented only for the Claude API and Claude Models on Google Cloud (Anthropic managed). `claude-sonnet-5-5` and `claude-sonnet-5-6` restrict which models the array may name.